Once code hands a credential to a Claude API client in Python SDK v2 or TypeScript SDK v1, the environment and the disk are not consulted for another. Without one, the client takes the first match in this list:

1. `ANTHROPIC_API_KEY`
2. `ANTHROPIC_AUTH_TOKEN`
3. the profile that `ANTHROPIC_PROFILE` names
4. the workload identity federation variables
5. the active profile on disk (named by the `active_config` file, otherwise `default`)

If items 1 and 2 are both present, the key is used and a warning is logged a single time. This order is the SDK's credential precedence.